While building a customer records tool in Go, a developer must add one field inside a nested object of a request, and the typed struct for that object lacks it. His workaround is to marshal the struct, edit a map two levels down, and encode everything again.

In the Anthropic Go SDK, the request option `option.WithJSONSet()` reaches nested body fields directly. Its first argument is an sjson path, written in the syntax of the github.com/tidwall/sjson library, and its second is the value. The following code uses made-up `Foo` types to show the pattern:

```go
params := FooNewParams{
	ID: "id_xxxx",
	Data: FooNewParamsData{
		FirstName: anthropic.String("John"),
	},
}
client.Foo.New(context.Background(), params, option.WithJSONSet("data.last_name", "Doe"))
```

The path `data.last_name` places `last_name` inside the `data` object, with the value `"Doe"`. He keeps using the typed params struct for every field it does define.